**Two things I can't find in Zoom Revenue Accelerator: moving a conversation to a different host, and fetching someone's playlist. Are those possible through the API?**

Both are in the Conversations tag of the Zoom Revenue Accelerator API:

```
PATCH /zra/conversations/{conversationId}/update_host
GET   /zra/users/{userId}/conversations/playlists
```

The PATCH request updates a conversation's host ID, and its operation ID is `UpdateConversationhostid2NewHostidByConversationId`. The GET request, `getUserPlaylists`, gets a user's playlist. The paths are keyed differently: the host update is addressed by conversation ID, while the playlist call sits under `/zra/users/` and is addressed by user ID. According to the Zoom plugin's endpoint inventory, the equivalents under `/iq/` are deprecated, including `getUserPlaylistDeprecated` at `/iq/users/{userId}/conversations/playlists`.